Listing peering numbers in Zoom Phone's Provider Exchange API takes one scope, whichever of the two list endpoints an app calls. There is no separate carrier scope for "List carrier peering phone numbers": it shares its permission string with "List peering phone numbers". According to the granular OAuth scopes reference in the Zoom plugin for Claude (anthropics/knowledge-work-plugins), that string is `phone:read:list_peering_numbers:admin` or `phone:read:list_peering_numbers:master`.